**Reading the organization from Go without an ID**

The endpoint GET /v1/organizations/me has no ID placeholder in its path, and the Go call for it needs nothing beyond a context. There is no organization ID to pass and no params struct to fill in. The anthropic-sdk-go library returns the result as a pointer to `anthropic.BetaOrganization`, with an error beside it. The beta method is `client.Beta.Organization.Get`.

```go
client.Beta.Organization.Get(ctx context.Context) (*anthropic.BetaOrganization, error)
```